**Is "Sign in with Claude" a finished product, and what terms am I agreeing to?**

*I'm new here and want to put a Claude button in my app. Is the OAuth feature behind it generally available? I'd also like to know which agreements cover it.*

It isn't a finished release. Claude Platform OAuth, the service behind both signing in with Claude and Linked billing, is a Beta Service, which means prerelease software. Anthropic provides it under two things: your agreement with Anthropic, of which the Commercial Terms of Service (anthropic.com/legal/commercial-terms) are one example, and the Service Specific Terms (anthropic.com/legal/service-specific-terms). Read whichever agreement you hold with Anthropic together with the Service Specific Terms before you add the button.